A deal lead needs more than the executive diligence brief offers, so their version adds one-line red and yellow issues by category with links to the full findings, a per-category progress table (docs reviewed, coverage, reds, yellows, and Complete / In progress / Blocked status), outstanding supplemental requests and questions to management, and a "Next 72 hours" section. For the working team, the structure stays the same while every one-liner becomes the finding's full house-format block. Both tiers are defined in deal-team-summary, a skill in the corporate-legal plugin of Anthropic's claude-for-legal repository.